Kofi manages software rollout at a construction firm. He wants to change how a Plugin gets installed and assumes he can add a field or two to the request he already uses for switching builds.

That request is the Update Plugin endpoint of the Claude Plugins API, `POST /v1/organizations/plugins/{plugin_id}`, and it does not write installation settings. Its job is to choose which stored version of an organization-owned Plugin is served, through the body parameter `served_version_id`. Installation settings are written at a separate path:

```
/v1/organizations/plugins/{plugin_id}/installation_settings/{target}
```

Calling Update Plugin for the wrong purpose has a cost: it pins the served version, and pinning cannot currently be undone through the API or in claude.ai. The Plugins API is available to Claude Enterprise organizations only, excluding those with HIPAA readiness enabled.